Mei, a backend developer, uses Claude Code in her terminal rather than inside the desktop app. Her company recently switched on per-user usage counts for Claude Desktop, and she assumed that had nothing to do with her command-line work.

It does touch it in one way. Her organization manages Claude Desktop on third-party (3P) mode from the Enterprise Admin Console, and usage analytics is turned on there. While usage analytics is on, Anthropic also records settings downloads made by Claude Code outside Claude Desktop. Each download record includes the user's Claude account ID, the time of the download, and the Claude Code version. So when Mei's Claude Code fetches its settings, a record with those details is kept. This recording applies while the organization has usage analytics on.